**When a terminal or `claude -p` run holds the conversation**

Resuming a Claude Code conversation in a terminal, or having it open in a `claude -p` run, prevents agent view from opening the matching stopped session's row. The simplest response is to keep working in the place where the conversation is live. Otherwise, quit that process or wait for it to end before retrying from agent view. This case, where the holder isn't a background session, is marked by `Open in a terminal` on the row and by the refusal `Can't open — this session is running in another terminal`.